A developer who wants to know which terms cover the npm package `@anthropic-ai/claude-agent-sdk` is directed to Anthropic's Commercial Terms of Service, published at https://www.anthropic.com/legal/commercial-terms. Use of the package is subject to that agreement, and the copyright belongs to Anthropic PBC, which reserves all rights. Both points are stated in LICENSE.md, the license file of anthropics/claude-agent-sdk-typescript, the GitHub repository for the TypeScript version of the Claude Agent SDK.